**Avoiding multiple tool calls for a single request**

A staff member asks Claude, "Find a room for six people at 10 a.m." Answering takes both the list of rooms and that day's bookings, and the company's API serves them from separate endpoints. If the MCP server, which supplies Claude's tools, mirrored the API endpoint by endpoint, Claude would have to make two tool calls to finish that one request. Developers avoid this by grouping endpoints around what people actually ask for. The resulting design gives Claude one tool per task, with each tool calling all the endpoints its task depends on.